Kwame, a property manager, asks Claude to update a record in a connected service, and Claude replies that it has no tool for the task. His coworker does the same thing daily, and her connector menu also lists a service that his lacks.

Their organization uses role-based connector permissions on Claude Enterprise, where custom roles control which connectors and tools a member can use. Blocking shows up in three places:

- **Connector menu:** blocked connectors don't appear, while connectors with at least one granted tool do.
- **Connector settings:** blocked tools are grayed out with "This tool is not enabled for your role. Contact your administrator."
- **Conversations:** asked to use a blocked tool, Claude reports that it has no tool for the task.

Kwame can open the connector's settings, look for the grayed-out tool, and then ask his administrator for access.